**Q: Our plan is to put the Claude for Healthcare fraud-detection skill in front of payment so it stops bad claims as they arrive. That's what it's built for, isn't it?**

No. The skill is not a real-time edit engine, and it is not a pre-pay claims editor. It is a retrospective sweep, and it generates leads for the SIU (special investigations unit).

Every output is an indicator for human investigation, not a determination. The plugin's README adds that everything in Claude for Healthcare is experimental, is provided as-is for evaluation against test or sandbox systems, and should not drive coverage decisions without qualified human review.